"It won't let me in" is the whole ticket that a grant writer sends to Aisha, who manages Claude for a wildlife charity. The writer was trying to log in to Claude from Word.

The charity has turned on sign-in for the Claude for Microsoft 365 add-in in the Enterprise Admin Console. When a member can't finish signing in, Aisha first asks for a screenshot, because each message points to a different cause. "We couldn't verify your browser" means the browser check on claude.ai couldn't finish. "Couldn't load your organization's settings" means the add-in couldn't get settings from `api.anthropic.com`. "Connection failed" means the add-in has the settings but can't connect to the provider.

Aisha matches the message to its cause and fixes the problem. She then asks the writer to select "Try again" or to sign in again.